**Decision Guide: Which Intercom Plugin Skill Fits the Task?**

The Intercom plugin for Claude Code offers three core skills: Intercom Analysis, Customer 360 and Install Messenger. They differ in subject and in output, so the choice follows from what you want to end up with.

| Your goal | Skill | What it produces |
|---|---|---|
| Understand patterns in support data | Intercom Analysis | Pattern reports with prioritized recommendations |
| Understand one customer | Customer 360 | A full customer profile in a single view |
| Put Intercom chat in an app | Install Messenger | Backend and frontend code |

**If the question spans many conversations,** rely on Intercom Analysis. It activates automatically when you ask about your support data, then retrieves conversations and identifies recurring themes for its report.

**When a single person is the subject,** use Customer 360. It aggregates four kinds of information: contact info, conversation history, key themes and outstanding items. The command takes an email address, as in the marketplace listing's sample:

```
/intercom:customer-360 jane@example.com
```

**For development work on your own app,** choose Install Messenger. The plugin's listing describes its output as production-ready code for both the backend and the frontend. That code adds the Intercom chat widget, called the Messenger, to the app with secure JWT-based identity verification.

The first two skills return findings about support data, while the third returns code.